# Trace of a first session against an empty memory store

A new support agent starts with no saved memories at all. It uses Claude's memory tool, which is available on Claude 4 and later models, together with `BetaLocalFilesystemMemoryTool`, a ready-made handler that stores memory on the local filesystem and ships in both the Python and TypeScript SDKs. The Python version looks like this:

```python
import anthropic
from anthropic.tools import BetaLocalFilesystemMemoryTool

client = anthropic.Anthropic()
memory = BetaLocalFilesystemMemoryTool(base_path="./memory")

runner = client.beta.messages.tool_runner(
    model="claude-opus-5-6",
    max_tokens=1024,
    messages=[{"role": "user", "content": "Note that our standup moved to 10am."}],
    tools=[memory],
)

final_message = runner.until_done()
print(final_message.content)
```

**Before any call.** The handler creates the memory root, so a directory exists by the time the first request arrives.

**The request.** With the memory tool enabled, `claude-opus-5-6` checks its memory directory before starting the task. Its reply ends with a `tool_use` block whose input is `{"command": "view", "path": "/memories"}`.

**The result.** Viewing an empty store is a success, not an error. The handler answers with the listing header and one line describing the empty directory:

```text
Here're the files and directories up to 2 levels deep in /memories, excluding hidden items and node_modules:
{size}\t/memories
```

Here `{size}` is a human-readable size and `\t` is a tab. Once files exist, each gets its own size-and-path line, with sizes such as `5.5K` or `1.2M`, down to two levels; names that begin with `.` and `node_modules` stay out of the list.

**The loop.** That text travels back in a `tool_result` block and the conversation is sent again so Claude can continue. The runner, which lives in the SDK's beta namespace, repeats this standard tool-use loop, and `until_done()` returns the final message.